# Troubleshooting process flowcharts in Claude

These entries cover common snags when asking Claude to draw a flowchart from a procedure document.

**"I can't find where to add my document."**
Look for the (+) button in the chat bar, which lets you browse your files. Dragging a file into the chat box area and dropping it there also works.

**"Our documentation is too messy to chart."**
Upload it as it stands, because perfect formatting is not required. Claude picks out decision points, parallel workflows and conditional logic from narrative descriptions, bullet lists, scattered emails or step-by-step instructions. You can keep revising and refining the flowchart with Claude afterward.

**"One phase is missing most of its steps."**
Ask Claude to expand only that section. List the steps to add and say that the rest should not change:

```
The implementation phase has a lot more steps than shown. Can you expand
that section to include: technical discovery call, sandbox setup, data
mapping session, initial configuration, testing phase, and training? Keep
the other sections at their current level of detail.
```

**"The chart runs the wrong way, and nobody can tell who owns what."**
Both are styling requests. Claude can reorganize the direction of flow and apply a color coding system that separates owners or stages:

```
Can you reorganize this to flow left-to-right instead of top-to-bottom?
Also use colors to distinguish different team owners—sales in blue,
customer success in green, implementation in orange.
```